**Q: Isn't the Salesforce in Claude plugin just the Salesforce MCP Server under a different name?**

No, the server is only one of its two parts. The Salesforce in Claude plugin pairs the Salesforce MCP Server with a set of prebuilt skills, meaning skills that come ready-made with the plugin. Those skills are aimed at four kinds of teams: sales, marketing, revenue, and B2B commerce.

One condition applies to the second part. Which of the prebuilt skills are available in Salesforce in Claude depends on your Salesforce licenses, so the set that one company can use may differ from the set that another can use.